**`ANTHROPIC_DEFAULT_OPUS_MODEL` and `ANTHROPIC_DEFAULT_SONNET_MODEL` on cloud providers**

`ANTHROPIC_DEFAULT_OPUS_MODEL` and `ANTHROPIC_DEFAULT_SONNET_MODEL` are the environment variables to set when an account has no quota for the 5.6 models. Claude Code 2.1.354 (December 21, 2026) changed Opus and Sonnet to 5.6 on Google Cloud's Agent Platform and in most Amazon Bedrock regions, and with no quota, requests there fail or hang. Three other platforms were changed to switch to an older Opus or Sonnet when the account lacks the new one: Claude Platform on AWS, Claude Models on Google Cloud (Anthropic managed), and Amazon Bedrock (Mantle).